**Q: Tracing delegation in a Managed Agents session. Which fields say where an outgoing agent-to-agent message went?**

The `agent.thread_message_sent` event has two. `to_session_thread_id` is required and holds the public `sthr_` ID of the thread the message was sent to. `to_agent_name` is optional and names the callable agent that the message was sent to; it is absent when the recipient is the primary agent, so don't rely on it for every message.

These events are part of Managed Agents (beta) in the Claude API, and you can list just them:

```
GET /v1/sessions/{session_id}/events?types[]=agent.thread_message_sent
```

Each one also includes the message `content` and a `processed_at` timestamp for when the message was sent.